Before a hack day, an organizer at a bicycle rental company wants a checklist so that a fresh machine can run agents locally by morning. The machine's only container tooling is an old `docker-compose` command.

The Docker Compose quickstart for self-hosted Claude Managed Agents needs the following:

* **The release archive**, with download access requested from your Anthropic account team.
* **A Claude API key**, created in the Claude Console. The server uses it for model calls.
* **The latest version of Docker Engine with the Compose plugin.** The command is `docker compose`, not the older `docker-compose`, so this machine needs the plugin.
* **`openssl` and the `ant` CLI**, both on the machine where Docker runs. `openssl` generates the secrets for the stack's `.env` file, and `ant` is the command-line tool used to chat with the agent.